**I keep hearing "just use Haiku" when speed comes up. Which version, and how is the ID spelled?**

The model to use is Claude Haiku 5.5. Its ID in the Claude API is `claude-haiku-5-5`, with hyphens between the digits and no dot. In a Python `client.messages.create()` call, you pass it as `model="claude-haiku-5-5"`.

Claude Haiku 5.5 offers the fastest response times while maintaining high intelligence, and that combination is why it fits speed-critical applications. After switching, look at effort, the model's main control for speed and cost. Setting `output_config={"effort": "low"}` selects the cheapest and fastest level, and `max_tokens` should leave room for thinking when you use it.